The Claude Console tab named **Authentication events** is the first place to look when debugging Workload Identity Federation (WIF) for an Idira Secure Workload Access (SWA) workload. It shows each exchange in which the workload trades its JWT-SVID, a short-lived JWT carrying its SPIFFE ID, for an Anthropic access token. If the exchange ends in a `401` `authentication_error`, the tab gives the reason, such as `jwt_issuer_mismatch` or `jwt_lifetime_too_long`. After a test call, it also displays the token's claims.